Font rendering and complex shape alignment are examples of problems that may need a person working in PowerPoint. Three cycles is therefore the limit on validating and fixing a populated pitch deck: the first two fix issues and re-validate, and the third documents whatever persists and escalates to the user. Escalation includes each open issue's slide number and description, an account of what was tried, and the file itself with the note "The following issues could not be resolved automatically: [list]. Manual review required." The protocol is set by the pitch-deck skill in Anthropic's anthropics/financial-services repository.